**Q: Disk is nearly full on our Docker host. OK to run `docker volume prune --all`? The host runs self-hosted Claude Managed Agents.**

No. Never run `docker volume prune --all` on the Docker host of a self-hosted Claude Managed Agents deployment, because it deletes the files of live sessions that are between turns.

Each session on Docker Compose has its own `/workspace` volume, and its sandbox stops when the session is idle. A session can therefore be live with no sandbox running, and its next sandbox is meant to find the same files. The low disk still needs attention, since session volumes share the database's disk and can stop the database by filling it. Start with `docker system df -v`, which shows each volume's size.